**`agent_with_overrides`: session-only changes to an agent's settings**

`agent_with_overrides` is a form of the `agent` parameter used when creating a Claude Managed Agents session. It lets a session override the agent's `model`, `system_` and `tools`, and the override holds for that session only. In the Ruby SDK those three settings are normally set on the agent object itself, through `client.beta.agents.create`. The name `system_` has a trailing underscore in Ruby so that it does not shadow `Kernel#system`.